**An exception right after the final result message**

A script using the Claude Agent SDK may receive its last result message and then stop with an error reading `Reached maximum number of turns`, while the Claude Code process beneath it exits with a nonzero code. This is designed behavior and not a bug. Any code placed after the message loop will be skipped unless the loop sits inside a try block. The sequence of yielding the result and then raising applies whenever a single-shot `query()` call finishes on an error result.